Only the "interesting" reasoning is worth resending, decides the author of a log-analysis agent on Claude Sonnet 5.5. Her filter keeps the long reasoning passages from past turns and discards the short ones, wherever they fall.

Preserved thinking, which Claude Sonnet 5.5 has, limits how `thinking` blocks may be pruned: those kept in a replayed conversation must form a contiguous window of the original sequence. Given blocks 1 to 6 in the order produced:

- Keeping 3, 4, 5, 6 is fine (dropped from the front).
- Keeping 1, 2, 3 is fine (dropped from the back).
- Keeping 2, 3, 4 is fine (both ends).
- Keeping 1, 2, 5, 6 fails block 5, the one after the gap.

Reordering blocks fails too. Her filter should trim from the ends and preserve order. The migration script `prefix_diff.py` reports violations in captured requests as `CHAIN-BREAK`.